**Pre-flight checklist: before deleting a plugin installation setting**

Use this list ahead of `DELETE /v1/organizations/plugins/{plugin_id}/installation_settings/{target}` in the Claude Enterprise Plugins API. An installation setting decides who can use an organization-owned plugin, either organization-wide or for one group.

1. **Confirm the key and the plugin.** The Enterprise Admin API key needs `write:plugins`, and the plugin must be organization-owned.
2. **Choose the target deliberately.** The literal `organization` removes the plugin's own organization-wide setting. An `rbac_group_` ID removes one group's setting.
3. **Work out what group members will get.** They fall back to the organization-wide value, or to a setting held by another of their groups, so look at both.
4. **Check that a setting exists.** A target with nothing of its own to remove answers `404`. The `organization` target does so when the plugin already inherits its marketplace's default.
5. **Prepare to parse the reply.** In the Python SDK, `client.organization.plugins.installation_settings.remove("rbac_group_01F3xQqQzXyWvUtSrQpOnMlK", plugin_id="plugin_01Hq3vX8kZcN2mB7pR4tY9wL")` corresponds to this response:

```json
{
  "type": "plugin_installation_setting_deleted",
  "plugin_id": "plugin_01Hq3vX8kZcN2mB7pR4tY9wL",
  "target": { "type": "rbac_group", "rbac_group_id": "rbac_group_01F3xQqQzXyWvUtSrQpOnMlK" }
}
```

   There is no `id` field; `plugin_id` and `target` together identify what was removed. For the organization-wide case, `target` is `{"type": "organization"}`.

6. **Pick the right evidence.** Comparing the plugin's `updated_at` before and after shows nothing, because a removal does not alter it. Look for the change on the Activity Feed.